The owner of a bicycle repair shop has a website that ranks well in search but looks tired. She wants a new look without losing her ranking, and she does not want to start from nothing.

Users of Rocket (Rocket.new), the Claude-based website generator, raised the same wish. According to Anthropic's case study, people who saw what the system could create from scratch began asking whether it could also revamp their existing websites, and that response shaped Rocket's roadmap.

When the case study was written, the team was building a feature for this. Users input a URL and specify constraints, and the system rebuilds the site accordingly. Example constraints were keeping the SEO (search engine optimization) intact while redesigning the visuals, or preserving the copy while updating the layout. The feature was described as under construction, not as released.